**Q: A teammate told me `/singlestore-query` in the SingleStore plugin for Claude Code can insert and update rows if you describe the change in English. True?**

That's mistaken. The `/singlestore-query` command turns natural language into read-only SQL, which reads data without changing it, so inserts and updates fall outside what the command is described as doing. Its description in the Claude plugin marketplace is "Natural language to read-only SQL via MCP." MCP is the Model Context Protocol, the standard through which Claude Code reaches SingleStore. Your teammate is right about the plain-English part: you describe what you want in natural language, and the command produces the SQL.